The `engines` range of a Claude Code plugin release states which Claude Code versions that release supports. When the newest release's range leaves out some users, the author can still serve them by tagging an earlier release that supports their version. Those users can get the earlier release in two situations: installing from the author's marketplace (the catalog that lists the plugin), or updating from a lower plugin version. This works only for users on Claude Code v2.1.323 or later.